Deleting a conversation in Claude Desktop on third-party (3P) may not clear everything that a connector's MCP App has saved. From version 20.10192.0, data stored for only that conversation is removed along with it, whereas anything the MCP App shares across conversations can remain on the device. This saved MCP App data can be found in the application-data directory, under `IndexedDB/` and `Local Storage/`.